A new analyst at a tutoring company is reviewing the customer records that his platform keeps in the Claude API. Some details are filled in and others are blank. He asks whether Anthropic checked the filled-in ones, and whether the blanks point to a broken response.

These records are user profiles from the beta User Profiles API, where a platform registers the end customers it serves. The details sit in the `BetaUserProfileExternalUserDetails` object, which describes the entity a profile represents as the platform states it. Anthropic does not verify these details, so a value there is his own company's statement.

The blanks are expected. Every field of the object is present, and a field reads `null` until the platform supplies a value. His report can treat `null` as "not yet supplied by us."